**No lookup table needed across studios**

An advertising network runs three Claude Enterprise organizations, one per studio, and some designers belong to all three. To disconnect a designer's apps everywhere, a developer starts building a table that maps each person to a separate identifier per studio.

The table is unnecessary, since a person has the same `id` in every organization. The repeated part is the request. The Admin API's beta call `POST /v1/organizations/users/{user_id}/sign_out` ends only the OAuth tokens issued for the organization that sends it, and tokens for other organizations survive. The tool should send it three times with the same `id`, each time with that studio's own `write:members` key and the header `anthropic-beta: admin-user-sign-out-2026-10-08`.

One kind of token remains after all three calls. OAuth tokens issued to the person's account, and not to an organization, keep working, and this request can't end them.